**Briefing: the Cloud SQL MySQL plugin**

Cloud SQL MySQL is a plugin listed in the Claude marketplace on claude.com. Its page sits at claude.com/marketplace/plugins/cloud-sql-mysql, and the final part of that address, `cloud-sql-mysql`, is the plugin's name written in lowercase with hyphens between the words.

**Purpose.** The marketplace listing describes the plugin in one sentence: "Connect and interact with a Cloud SQL for MySQL database and data." That sentence names two actions, connecting and interacting, and it names what they apply to, which is a Cloud SQL for MySQL database together with its data.

**Two similar names.** The plugin is called Cloud SQL MySQL, while the kind of database that it works with is called Cloud SQL for MySQL. The word "for" appears only in the name of the database.

**Status.** The Claude marketplace page for Cloud SQL MySQL carries the label "Anthropic verified", which is displayed with the plugin's name and description. The same page also shows an install count, which stood at 517 when the listing was recorded.